After a night of flaky networking, a DevOps contractor named Lena finds that her setup job produced three different Anthropic-assigned hostnames where she expected one. Her HTTP wrapper automatically resends any request that times out, and she assumed that an identical request would return the same result.

The cause is how Create Tunnel works in the Claude API's Tunnels API. Each `POST /v1/tunnels` call allocates a fresh hostname and provisions an MCP (Model Context Protocol) tunnel. The call is not idempotent, meaning that repeating it does not return the earlier result. It creates another tunnel with a new hostname.

Lena should turn off blind retries for this request and save the returned `id` and `domain`, so later runs skip creation when a tunnel is already recorded. The Tunnels API is in research preview, requires the `anthropic-beta: mcp-tunnels-2026-06-22` header, and may change without a deprecation period.